# Worked example: who has to approve a payments API change in Claude Approvals

The repository enforces this policy, which has no `mode: observe` line:

```yaml
# .claude/approvals.yml
version: 1
locals:
  payments_owner: { count: 1, from: [acme/payments, "!pr/authors"] }
  strict:
    verdict: { claude: comments, seats: [{ count: 2, from: humans }, "@payments_owner"] }
rules:
  - purpose: "The payments API takes two people, one of them a payments owner."
    paths: ["services/payments/api/**"]
    use: ["@strict"]
  - purpose: "Everything else takes two people."
    paths: ["**"]
    verdict: { claude: comments, seats: 2 }
```

Dana has write access and opens a pull request, not from a fork, that edits `services/payments/api/charge.go`.

**Which rules apply?** Both `paths` lists include the file and neither has a `"!"` item, so both rules match. A matching rule applies when its `mode` is `enforce` and its `if` is true or absent, which holds for both.

**What is required?** The first rule copies `strict` through `use`: two people, one of them from `acme/payments` and not an author. The second wants two people. Approvals takes the strictest verdict, ranking `blocks` over `comments` over `approves`, so Claude comments. Each rule's `seats` must be met, but one person can count in several rules. Neither rule sets `max_age`; if they did, results would expire at the shortest.

**Does Dana count?** At the commit the pull request was opened with, Dana can count without approving in any set that includes her. The `"!pr/authors"` item keeps her out of `payments_owner`. After a later push, the author who can count is the person who both wrote and pushed the latest commit. An author can meet `seats: 1` alone, except on a fork's or outside contributor's pull request, but these rules need two.

**What finishes it?** Lee, a payments owner with write access, approves in a GitHub review or comments `@claude approve`. The approval has to be on the latest commit or an earlier one that still counts.